Inscribe's AI Risk Agents are powered by Claude and automate document verification, fraud detection and risk analysis while maintaining strict data privacy standards. Anthropic's article "Building AI agents for startups," dated November 3, 2025, reported that Inscribe used them to reduce fraud review cycles from 30 minutes to 90 seconds. Review output for Inscribe's financial institution customers rose 70x.